**No custom credential script needed**

Akira maintains developer tooling at a robotics firm. Some engineers keep AWS credentials in a shared credentials file, some sign in through SSO, and build machines have attached roles. Akira has started a wrapper script that gathers credentials from each place and hands them to Claude Code.

The wrapper is unnecessary. On Claude Platform on AWS, the Anthropic-operated Claude API with AWS authentication, Claude Code can sign requests with SigV4, which authenticates the caller as an IAM principal. It finds credentials through the standard AWS credential chain: environment variables, shared credentials in `~/.aws/credentials`, IAM roles, AWS SSO sessions, and any other sources the AWS SDK supports.

Each engineer keeps their current arrangement, provided the principal has permission to invoke the Anthropic service. Akira only checks that `ANTHROPIC_AWS_API_KEY` isn't set, because a workspace API key takes precedence over SigV4 and AWS credentials are then ignored.